Reviewing a colleague's pull request, Hannah at a ski resort notices that a server is called `lift-status` in one part of the agent's Terraform file and `lifts` in another. Her colleague thinks that the second label is a free nickname.

It is a reference, and it has to match. In the `anthropic_beta_bedrock_agent` resource of the Anthropic Terraform provider, which manages a Managed Agents agent on Amazon Bedrock, `tools.mcp_toolset.mcp_server_name` is the name of the MCP server that the toolset's tools come from. The string is 1-255 characters long, and it must match a server name from the `mcp_servers` array.

Since the `mcp_servers` array names the server `lift-status`, Hannah asks for the toolset entry to use the same name:

```terraform
tools = [{
  mcp_toolset = { mcp_server_name = "lift-status" }
}]
```